Slides that already match their report, progress visible from a phone, comments left for Claude on a slide, and a task that repeats on a schedule are what Anthropic set out to show with an imagined example on September 16, 2026. In it, a report due at noon and a five-slide deck come out of one conversation, and a Monday schedule has Claude begin the next report unprompted. The example is the weekly-report scenario for the unified Claude, formed from Claude Cowork and chat.